Anthropic's "Refusal categories" reference includes a per-value list of models. On Claude Platform, the refusal category classifies a request that a Claude model declined, and for each value of that category the reference names the models that return it. That information appears next to an explanation of what the value covers and guidance on handling it.